**Where does a message thread live on Anthropic's side, and for how long?**

It lives in memory, encrypted under a server-managed key, and the Claude API never writes it to durable storage. Deletion happens no more than 1 hour after the thread's last use. This applies to message threads, the beta feature (header `message-threads-2026-08-12`) that keeps a conversation on the server so each turn sends only new messages.

Despite the short lifetime, message threads are not eligible for zero data retention (ZDR). The ineligibility is limited to threads themselves: using them does not affect your use of other features that are ZDR eligible.